Reading and replacing are the two operations that became available on December 3, 2026 for the plugins and the GitHub repositories inside an Access bundle. A script in a Claude Enterprise organization could, for example, fetch a bundle's current repositories and then send a replacement set. The interface for this work is the Claude Tag API. Because these endpoints shipped as a beta for Claude Enterprise organizations, calls to them carry the beta header `experimental-claude-tag-2026-10-21`.